**Security review flagged our Compliance API key as "high blast radius." We only use it to look up claude.ai project IDs for tagging, so is that overblown?**

The reviewer has it right. Looking up IDs through List projects in the Compliance API takes the `read:compliance_user_data` scope, and any key with that scope can read every chat, file, and project in your organization, whatever narrow job you use it for. Give that scope a key of its own. The Admin API key that sets project tags (the project tag endpoints are in beta under the header `ce-project-tags-2026-10-09`) should never carry it. In practice that means two keys: one that looks up the IDs and one that applies the tags.